# Environment Variable Credentials in `anthropic_beta_vault_credential`

In the Anthropic Terraform provider, which is in public beta, the `anthropic_beta_vault_credential` data source describes an environment variable credential through the read-only attribute `auth.environment_variable`. With this kind of credential, a secret value is substituted for a placeholder in outbound requests. Three attributes describe the arrangement: `secret_name` gives the name of the environment variable, `injection_location` says where in the outbound request the secret value is substituted, and `networking` says on which outbound hosts the substitution happens.

## Position within the request

Two Boolean attributes make up `injection_location`. The `header` attribute reports whether the placeholder is substituted in request header values. The `body` attribute reports the same thing for the request body.

## Destination of the request

The `networking` attribute contains two nested attributes. One of them, `unrestricted`, has no fields. The other, `limited`, has a List of String named `allowed_hosts`, which names the destination hosts of the outbound requests that the credential's secret is substituted into.

Matching follows two rules. An ordinary entry matches the request host exactly. A wildcard entry such as `*.example.com` matches any subdomain of `example.com`, but it does not match `example.com` itself.

## Outline

```text
auth.environment_variable
  secret_name            String
  injection_location
    body                 Boolean
    header               Boolean
  networking
    limited
      allowed_hosts      List of String
    unrestricted         (no fields)
```

Every attribute in this outline is read-only. The host list is reached by the full path `auth.environment_variable.networking.limited.allowed_hosts`, and the header flag by `auth.environment_variable.injection_location.header`.